`client.Organization.SpendLimits.IncreaseRequests.Approve` approves a spend limit increase request in the Anthropic Go SDK. It has three arguments: a `context.Context`, the request's ID as a string, and a body of type `anthropic.OrganizationSpendLimitIncreaseRequestApproveParams`. The method sends POST `/v1/organizations/spend_limit_increase_requests/{spend_limit_increase_request_id}/approve` and returns a `*anthropic.OrganizationSpendLimitIncreaseRequestApproveResponse` together with an `error`.

```go
client.Organization.SpendLimits.IncreaseRequests.Approve(
	ctx context.Context,
	spendLimitIncreaseRequestID string,
	body anthropic.OrganizationSpendLimitIncreaseRequestApproveParams,
) (*anthropic.OrganizationSpendLimitIncreaseRequestApproveResponse, error)
```